**Q: I'm waiting on `session.thread_terminated` for the main thread of my Managed Agents session so I can clean up, but it never shows. The subagent ones arrive fine.**

It won't show. `session.thread_terminated` is a webhook for child threads only, meaning the subagent threads of a multiagent Claude Managed Agents session. It fires in two cases: a child completed its work, or the thread was archived.

The primary thread's end is reported at the session level, as `session.status_terminated`, which fires on completion or on error. Subscribe your endpoint to that type as well and hang your final cleanup on it. Keep `session.thread_terminated` for per-subagent bookkeeping, and remember that receiving it doesn't prove the child finished its work, since archiving a thread triggers the same event.